Halfway through a long day, a web designer clears the conversation in Claude Code and finds the changes pane still on screen, though switching to an older session had closed it earlier. Both behaviours come from the diff mod's `command.run` hooks.

On `/clear` and `/resume`, the plugin forgets the session's state, including the pinned repository. `/resume` closes the pane, while `/clear` leaves an open pane up and reads the repository it shows afresh.

The hook for `/diff` itself pins the repository when none is pinned and the pane is closed. It then opens or closes the pane, says which, and remembers the choice. Without the fullscreen layout, the pane is focused and closes on Escape. A run of `/diff` that starts before the last one has finished does nothing.